**A dashboard that marks everyone as upgraded**

The internal dashboard of a furniture-catalog copywriting tool shows a green tick for any shop whose sign-up response included an `access_token`. Every shop is green, including the earliest ones, so the developer assumes that all of them hold personal credentials.

That check is misleading. The tool charges shops through Linked billing, the beta Claude Platform OAuth feature where customers pay for usage through their own Claude organization. When a shop approved only the deprecated scope `org:billing_attribution`, the code exchange still returns an `access_token`, yet the shop has no token of its own. That value must never be used as a customer's own access token.

The tick should depend on the approved scope instead. Shops on the deprecated scope are billed only as the operator service account, the back end's own identity, until they approve again with `billing:attribution offline_access`.